**Q:** I've always figured a stronger bound can only make a proof look better. Doesn't the math-olympiad skill keep the most powerful construction it found?

**A:** It doesn't. The "overkill" step of the Presentation Pass Prompt, which the math-olympiad plugin in Anthropic's claude-plugins-official repository gives to a fresh subagent polishing a verified proof, asks whether any bound is stronger than needed or any construction more general than the problem requires. The instruction is to "Match the strength of each tool to the strength of what it's proving." Its example is concrete: if a double exponential works but a linear function also works, use the linear one. The reason given is that the reader will otherwise wonder what the double exponential is hiding.